Mintlify's linked billing (beta) has Anthropic bill a customer for Claude usage in the Mintlify documentation platform, provided Anthropic bills the customer's Claude Platform organization directly and the organization is linked in Mintlify. The customer can use an existing Anthropic commitment or pay as you go. Two limits apply: some credits can't be used, and any subscription that Mintlify charges is billed separately.